**Q: My agent has been writing memories all day, but `updated_at` on the `anthropic_beta_memory_store` hasn't moved. I'm guessing it only tracks the store itself, not the memories inside?**

Your guess is right. In the Anthropic Terraform provider, `updated_at` records when the memory store, the named container for agent memories, was last changed. It moves when the store's `name`, `description` or `metadata` changes, and also when the store is archived. Changes to the store's memories don't update it.

Its companion, `created_at`, records when the store was created. Both attributes are read-only Strings holding RFC 3339 timestamps.